A general counsel at a growing e-commerce company hopes to hand incoming customer data requests to an automated tool that would pull the records, decide what to withhold and email the reply.

The dsar-response skill in Anthropic's claude-for-legal privacy-legal plugin, which drafts responses to Data Subject Access Requests (DSARs), states three limits that leave people in the process. First, it does not query systems directly. It walks through the checklist of systems, and a human or a connected tool runs the actual queries. Second, it does not make exemption calls on close cases, and instead flags them for a lawyer. Third, it does not send the response. Its sequence is "Draft, review, human sends."

She still needs a person or connected tool for the queries, a lawyer for close exemption questions, and a human to review and send each letter.